Someone who already knows how the first-party Claude API retains data has nothing new to learn about retention policy for one of the two Google Cloud options. On it, the processor of the data is Anthropic rather than the cloud provider, and the policy is unchanged from the first-party one. Check the full product name before relying on this, since it holds for Claude Models on Google Cloud (Anthropic managed) and not for the Google managed variant.